**Fixing a bug too early hides translation errors**

A parity gate that compares a port with its original reports a difference wherever a bug has been fixed. If the TypeScript port of toml 0.10.2 repaired its handling of control characters, all such scenarios would differ, and genuine translation mistakes would be masked by that noise. The repair itself was acknowledged as correct and deferred to a flagged patch after parity. On these grounds the run1-toml difference report in Anthropic's code-migration-kit-with-claude-code ruled that the control-character bug in `_dump_str` be reproduced exactly.